`bash_20250124` and `text_editor_20250728` are schema-less tools in the Claude API. Anthropic defines both, and the description of their inputs is already built into the model, where a developer cannot modify it. Each declaration therefore carries a `type` and a `name`, and an `input_schema` must not be passed:

```json
[
  {"type": "bash_20250124", "name": "bash"},
  {"type": "text_editor_20250728", "name": "str_replace_based_edit_tool"}
]
```

The first entry lets Claude request shell commands, and the second lets it request file views and edits.